Long agent sessions need their history shortened, yet under preserved thinking, replacing old messages on the client is an edit that breaks later reasoning. An append-only alternative keeps thinking in the retained turns valid. Developers can use it on Microsoft Foundry, Google Cloud Vertex AI, Claude in Amazon Bedrock (`bedrock-mantle`), Claude Platform on AWS and the Claude API, after checking that their model is supported on that platform, because the lists differ. The feature is on-demand compaction, in beta as `compact-2026-09-04`.